Three Anthropic-led workshops with agents in their titles appeared on the same agenda: Koki Yoshida's "Ship your first Managed Agent", Sam Jiang's "Agents that remember" and Liam Plambeck's "Agent Battle: Mine the most diamonds in 45 minutes". Another, "How we Claude Code", was assigned to Jason Schwartz, also of Anthropic. Each of the four had a 45-minute slot at Code w/ Claude 2026 Tokyo.